`https://sts.windows.net/<TENANT_ID>/` is the `iss` claim of a v1.0 Microsoft Entra token, replacing the `https://login.microsoftonline.com/<TENANT_ID>/v2.0` found in v2.0 tokens. An Azure workload that presents v1.0 tokens to the Claude API through Workload Identity Federation needs its Anthropic federation issuer registered with that exact URL. Discovery mode works for both URLs because they share the same JWKS (JSON Web Key Set). The relevant issuer fields look like this:

```json
{
  "issuer_url": "https://sts.windows.net/<TENANT_ID>/",
  "jwks": { "type": "discovery" }
}
```